**Q: Claude Code plugin hook script needs the user's `api_token` setting. Is there an env var?**

There is. Claude Code exports every option declared in the plugin's `userConfig` (the settings it prompts the user for when the plugin is enabled) to hook processes. The variable is named `CLAUDE_PLUGIN_OPTION_<KEY>`, with the key converted to uppercase. For an option called `api_token`, a shell-form hook reads `$CLAUDE_PLUGIN_OPTION_API_TOKEN`. An option called `api_endpoint` arrives as `$CLAUDE_PLUGIN_OPTION_API_ENDPOINT`.

The export covers all options, including the ones marked sensitive. Don't count on the same variables in other places, though: plugin monitor processes and MCP `headersHelper` scripts don't receive option values in their environment.